`legal-clinic/references/plausibility-bands/IL.md`, the Illinois deadline bands file in Anthropic's Claude for Law School Clinics plugin, gives a short instruction on local rules: "Always confirm." It singles out the Circuit Court of Cook County, noting that this court has its own General Orders and local rules, which are separate from the statewide Illinois Supreme Court Rules.